Storing a refresh token does not leave your app as the only party with a say over it. In Sign in with Claude (beta), the token, which your app uses to get new ID tokens without another sign-in, is tied to something that the user can end, and that you as the developer can end too. The thing that it is tied to is called a sign-in connection.